Farid looks after Linux development environments. His company installs bubblewrap in a custom directory that isn't on `PATH`, and some developers work inside unprivileged containers. He wants Claude Code's Bash sandbox, which isolates shell commands from the filesystem and network, to work in both setups.

For the custom install, `sandbox.bwrapPath` points the sandbox at a bubblewrap binary outside `PATH`. This key is managed-only, so Farid must deploy it through the organization's managed settings; developers can't set it in their own files.

For the containers, `sandbox.enableWeakerNestedSandbox` runs the Linux sandbox inside an unprivileged container. That key has a wider scope and can go in any settings file: user (`~/.claude/settings.json`), project (`.claude/settings.json`), local (`.claude/settings.local.json`) or managed.